**Async results that a thread is expected to reject**

Before sending an async tool result on a message thread in the Claude Messages API, check two things. Was the tool defined by a `tool_addition` block (part of the beta mid-conversation tool changes)? Did the preceding response leave a server tool call, an MCP connector call, or a run of Claude's code unfinished? If either holds, a running result for a call in progress or a late result for an earlier call should be expected to fail with a 404 error whose code is `thread_not_found`.